**I assumed Anthropic still vets my image and isolates tool calls even when I host the sandbox myself. Does it?**

It can't. With Claude Managed Agents self-hosted sandboxes, Anthropic runs the agent loop, while bash, file operations and code execute in your container. Three things are outside its reach as a result:

- Anthropic cannot verify your image or your supply chain.
- It cannot sandbox tool execution inside your container.
- It cannot enforce retention once tool output reaches your infrastructure.

The matching controls sit with you. Vet what goes into the image, harden the container, run the tool process with least privilege, and set your own log retention and redaction.